`oldest_queued_at` is a timestamp in the work queue statistics of a self-hosted Claude Managed Agents environment (beta). It belongs to the oldest item still in the queue, whether that item is waiting to be claimed or is claimed but unacknowledged, and it shows how long the item has waited. With no such item the JSON value is `null`. SDKs represent that as `None` in Python and Rust, `nil` in Ruby, `Optional.empty()` in Java and `""` in Go.